A recipe for pruning conversation history on the client, whether it comes from Anthropic's cost guide or from the cookbook, does not settle whether the resulting edit is valid on the Claude API. Those recipes leave out a set of rules that applies to history edits. A developer should check a planned edit against the page that governs the matter, Anthropic's Preserved thinking page.